**Q: Before I bother installing it, I'm curious what people who tried the Claude iOS app early found it good for. Did Anthropic share any feedback?**

It shared a brief summary. According to Anthropic's May 1, 2024 announcement, early testers reported that the Claude iOS app was "exceptional" for three kinds of activity: brainstorming ideas on the go, getting quick answers to questions, and analyzing scenes and images from the real world. The last of these relates to the app's vision capabilities, which let users take new photos, use photos from their library, or upload files. This feedback is Anthropic's account of what its early testers reported at the time of launch.